Hikers using a trail-planning site like the "Why this route?" note beside each suggestion. The Ruby developer never requested that content: with thinking on, Claude Opus 4.5 summarizes its reasoning by default, as Claude Opus 4.6 and 4.1 do. On Claude Opus 5.6 the note is blank, and no error explains it.

Claude Opus 5.6 returns empty `thinking` blocks by default, so the summaries now have to be requested. The `display` field of `thinking` does this:

```json
{ "type": "adaptive", "display": "summarized" }
```

In the Ruby SDK the field is spelled `display_`, and in C# and Go it is `Display`.

The content isn't limited to reasoning. With `"summarized"`, Claude Opus 5.6 returns reasoning summaries mixed together with summaries of progress updates, the longer text between tool calls. The summaries aren't the model's original wording, so use them only for display.